**Prompt input undo and the auto-compact warning threshold in Claude Code**

Prompt input undo moved to Ctrl+_ in Claude Code version 1.0.45 on July 10, 2025. The change avoided breaking existing Ctrl+U behavior and matched the undo shortcut in zsh. The auto-compact warning threshold was adjusted the next day: version 1.0.51, released on July 11, 2025, increased it from 60% to 80%.